**When consensus for the reported quarter is missing**

If the tools return no consensus estimate for the period a company just reported, the earnings recap states results as absolute figures and growth rates, and no consensus number is invented. Only when that estimate exists does the headline bullet say that revenue beat or missed consensus and by what percentage. This conditional beat/miss rule is an instruction to Claude in the equity research template of the S&P Global plugin's tear-sheet skill.